An online cooking instructor lost a popular lesson video to a copyright complaint and wonders what actually happens if she formally disputes the removal. The takedown skill in the ip-legal plugin of Anthropic's claude-for-legal repository describes the mechanism plainly. A DMCA counter-notice, the subscriber's formal response under §512(g)(3), puts removed content back up unless the original sender of the takedown sues within 10–14 business days.

The next move therefore belongs to the complainant, who can either let the window pass or go to court. That is why the skill calls counter-notices "the step before litigation." For the instructor, disputing the removal could restore the video, and it could also prompt a lawsuit. The skill's `--counter` mode drafts the document, and its gate requires confirmation that an attorney has reviewed it before it is sent.